**The `skills` field is not applied to teammates**

The `skills` field of a subagent definition has no effect on a Claude Code agent team teammate spawned from that definition. Claude Code skips it in both display modes, in-process and split-pane. The teammate, a separate Claude Code instance working under the lead session, loads its skills from your project and user settings instead. Agent teams are an experimental feature that stays disabled until `CLAUDE_CODE_EXPERIMENTAL_AGENT_TEAMS=1` is set in settings.json or the environment.